Reading Transcripts and Safety Case files, deleting files, and cutting Anthropic off from the bucket are all possible for two groups in an AWS account: people able to create IAM roles, and people with wide permissions on Amazon S3 and AWS KMS. It therefore matters who else works in the account you choose for Enterprise Frontier Safeguards customer-owned storage, the beta feature that keeps Claude workspace safety data in your S3 bucket. Anthropic recommends a dedicated account holding only that bucket.